Claude for Manufacturing keeps commercial rates out of its repository. Nothing in the plugin writes rates to a file in the repo, and no skill reads a rate from one. The repository's `.gitignore` covers `.env`, so a plant that uses the environment-variable route, with variables such as `MFG_LABOR_RATE`, and prefers to hold them in a local file can do so.